**How to find the Agent Skills specification from the anthropics/skills repository**

A reader who opens Anthropic's GitHub repository anthropics/skills in search of the Agent Skills specification will find a file whose name looks right, `spec/agent-skills-spec.md`, but the specification is no longer kept there. These steps lead to the current text.

1. Open `spec/agent-skills-spec.md`. Under the heading "Agent Skills Spec", the file holds a single sentence that gives the new location:

```markdown
# Agent Skills Spec

The spec is now located at <https://agentskills.io/specification>
```

2. Go to https://agentskills.io/specification, which is the address the file names as the home of the spec.

3. For information about the Agent Skills standard, follow the note at the top of the repository's README, which sends readers to agentskills.io. The same note says that the repository contains Anthropic's implementation of skills for Claude.

4. Return to the repository to see actual skills. The README defines skills as folders of instructions, scripts and resources that Claude loads dynamically to improve performance on specialized tasks. Each skill in anthropics/skills is self-contained in its own folder with a `SKILL.md` file.

5. For guidance on writing a skill, use the article "How to create custom skills", which the README links at https://support.claude.com/en/articles/12512198-creating-custom-skills.